Port 27182 needs no extra setting, but anyone who moved the local CAD server to another port has to set `FUSION_MCP_PORT` for Anthropic's Claude for Manufacturing plugin. That server runs on the user's own machine, and it works only while the desktop app is open with a document. It is switched on under Preferences → General → API in the Autodesk Fusion desktop app, where the option is named Fusion MCP Server.